**Why `BUG(port)` was proposed**

`BUG(port)` is a greppable marker that the run1-toml difference report, in Anthropic's code-migration-kit-with-claude-code repository, proposed for places where a port deliberately reproduces a defect in the original code. The report gave two reasons drawn from its comparison of TypeScript ports of toml 0.10.2's `encoder.py`. The author of Translation B, the scratch baseline, had to guess the policy on bugs in the original. Translation A, which followed the rulebook, reproduced those bugs but left no machine-findable record that they were bugs.